Code can keep a conversation going even where the Claude Messages API declines to run message threads, the beta feature that stores a conversation server-side between turns. One case of refusal is an organization with HIPAA readiness enabled. The fallback is to send requests with no `thread` field, and the SDK thread helper takes it when created with the value `"continue_unthreaded"`. Python (`anthropic` 2.2.0 or later) passes that value as `unsupported_request_behavior`, while TypeScript names the option `unsupportedRequestBehavior`.

```python
thread = client.beta.messages.thread(
    model="claude-opus-5-6",
    max_tokens=16000,
    unsupported_request_behavior="continue_unthreaded",
)
```